While hand-building AWS roles for a hiking-trail recommendation app, a developer finds one that never mentions the encryption key and is tempted to add the missing lines. The roles give Anthropic access to an Amazon S3 bucket for customer-owned storage, a feature of Enterprise Frontier Safeguards (EFS, in beta) on Claude Platform that keeps Sealed Safety Data in the customer's cloud account.

Nothing is missing. The IAM role ending in `media-erasure` has no permissions on the bucket's KMS key, and it is the only one of the seven roles in that position. It does two things: it lists `media/`, and it permanently deletes object versions under that prefix. The other six roles each hold at least `kms:Decrypt`. The developer should copy this role's permissions from the CloudFormation template without adding a key statement.